**We run long Claude generations as Amazon Bedrock batch inference jobs, and I was hoping to resume the ones that get cut off, maybe using message threads too. Possible?**

Neither works on Amazon Bedrock, whether you use `bedrock-mantle` or `bedrock-runtime`. Resumable Messages (beta, header `resumption-2026-10-08`) continues a stopped turn with a resumption token, and a request in a Bedrock batch inference job doesn't get such a token. It can't send one either, so a batch job can't be used to finish a turn begun elsewhere.

Message threads are not available on Bedrock, and that holds with or without Resumable Messages. To resume turns on Bedrock, send the requests outside a batch inference job. On `bedrock-runtime`, use the InvokeModel API.